The pitch-deck skill, included in the Pitch Agent plugin of Anthropic's financial-services GitHub repository, treats content overflow as a common failure when Claude populates investment banking PowerPoint templates. Its solution is to set explicit box widths. For footnote boxes it gives specific figures that depend on the slide's aspect ratio: 32.5cm for 16:9 slides and 24cm for 4:3 slides.